The widest cloud choice of models for tuning an agent's token use is on Claude Models on Google Cloud (Anthropic managed), with 18. Amazon Bedrock follows with 17, and Claude Platform on AWS has 15. These three are the only cloud platforms with such a list for Claude Managed Agents. The counts refer to models that support effort, the parameter that balances response thoroughness against token efficiency.